**GitHub repository resources: more than one per session**

A GitHub repository resource is the entry that mounts one repository into a Claude Managed Agents session, and a single session can hold several such entries. Every entry has its own URL, mount path and authorization token. In the Java SDK's beta API, two repositories intended for the same session look like this:

```java
var frontend = BetaManagedAgentsGitHubRepositoryResourceParams.builder()
    .url("https://github.com/org/frontend")
    .mountPath("/workspace/frontend")
    .authorizationToken("ghp_your_github_token")
    .build();
var backend = BetaManagedAgentsGitHubRepositoryResourceParams.builder()
    .url("https://github.com/org/backend")
    .mountPath("/workspace/backend")
    .authorizationToken("ghp_your_github_token")
    .build();
```